**Q: If a prepaid contract is cancelled midway, I assume the amortization has to speed up instead of continuing on the old schedule. Does Anthropic's journal-entry-prep skill flag that?**

It does. Among its considerations for amortizing prepaid expenses over their benefit period, the journal-entry-prep skill advises checking for cancelled or terminated contracts that require accelerated amortization. The skill, part of the Finance & Accounting plugin in anthropics/knowledge-work-plugins, gives three related pieces of advice. It says to maintain an amortization schedule showing start dates, end dates and monthly amounts, and to verify that new prepaids are added to that schedule promptly. It also says to review for prepaid items with immaterial amounts that should be fully expensed.